**We're on Claude Platform on AWS. I figured I'd list user profiles with the same bearer token and api.anthropic.com URL. Right?**

Not for that platform. On Claude Platform on AWS, the call goes to a regional AWS host and is signed with AWS SigV4 (Signature Version 4) using your AWS credentials:

```bash
curl https://aws-external-anthropic.$AWS_REGION.api.aws/v1/user_profiles \
    -H 'anthropic-version: 2026-10-21' \
    --aws-sigv4 "aws:amz:$AWS_REGION:aws-external-anthropic" \
    --user "$AWS_ACCESS_KEY_ID:$AWS_SECRET_ACCESS_KEY" \
    -H "x-amz-security-token: $AWS_SESSION_TOKEN" \
    -H "anthropic-workspace-id: $ANTHROPIC_AWS_WORKSPACE_ID"
```

The path stays `/v1/user_profiles`. Your region appears in both the hostname and the `--aws-sigv4` string, `--user` supplies the access key ID and secret key, the session token travels in `x-amz-security-token`, and `anthropic-workspace-id` carries your workspace ID.